**`isLocalDevMcpEnabled` in Code sessions**

When the Claude Desktop on 3P key `isLocalDevMcpEnabled` is `false` and `allowedPluginMcpServers` is unset, Code sessions receive a managed policy, supplied as Claude Code managed settings. It consists of an `allowedMcpServers` list that admits remote servers and some of your plugins' local servers, together with `allowManagedMcpServersOnly`. This holds whether or not `managedMcpServers` is set. A separately deployed Claude Code policy can replace it.